**Pocket glossary for readers of Anthropic C# SDK code**

**`ApiKey`.** The `AnthropicClient` property that holds a Developer API key when an application supplies its own credential for the Claude API.

**`AuthToken`.** The companion property for an access token, for example one that Workload Identity Federation issues.

**Chunk.** One piece of a streamed response. A program can process each chunk the moment it arrives, without waiting for the remainder.

**`CreateStreaming`.** The streaming method for Messages requests. It accepts a `MessageCreateParams` object, named `parameters` here, and is consumed with `await foreach`:

```csharp
await foreach (var message in client.Messages.CreateStreaming(parameters))
{
    Console.WriteLine(message);
}
```

**Credential precedence.** The SDK's ordering that settles which credential is used when more than one source offers one.

**`IAsyncEnumerable`.** The .NET interface that the SDK's streaming methods return. Those methods generally map to responses in SSE (server-sent events) or JSONL form.

**`Streaming` suffix.** The naming rule for streaming methods. Every one of them ends in `Streaming`, and the rule holds even when no non-streaming version of the method exists.

**`tryAGI.Anthropic`.** The current NuGet home of the community-built tryAGI client, which was once published as `Anthropic`. A project that needs to keep using that former client must point its package reference at `tryAGI.Anthropic`.

**`WithOptions`.** A method found on every client and every service. It applies a modified configuration temporarily and shares the original's connection and thread pools. The changed options can be built with a C# `with` expression, the language feature written as `options with { ... }`.